# Worked example: tailoring Claude Tag for one Slack channel

An admin on a Team plan has launched Claude Tag, the product that lets people mention Claude in Slack channels. She wants shared guidance everywhere, plus extra guidance, one more tool, and a different model in `#support`. Everything happens at `claude.ai/admin-settings/claude-tag`.

**The rule she relies on.** On the **Channels** tab under **Claude's access**, **Slack** governs every workspace and channel, and a workspace or channel entry governs just that place. Lower levels inherit from higher ones. A channel's own instructions and access are added to what it inherits, but its own model replaces the inherited one.

**Step 1: guidance for everyone.** She selects **Slack** and writes "Keep summaries short" in **Slack instructions**. These standing instructions apply to every channel.

**Step 2: guidance for one channel.** She opens the page for `#support` and writes "List the ticket number first" in **Channel instructions**, which apply to that channel only. Because instructions add up, `#support` now has both.

**Step 3: more access than the default.** Still on the `#support` page, she clicks **Add** under **Claude's access** and picks what to add. The choices include **Connector**, **Domain**, and **Bundle** (a named set of connectors, repositories, domains, plugins, and instructions). She chooses **Connector**. The channel keeps the access it inherited and gains this on top.

**Step 4: a different model.** She sets **Model** on the `#support` page, and that choice replaces the inherited model there. To change the default everywhere, she would have used **Model** at the top of the Claude Tag page. A workspace's page has the same **Model** control for changing one workspace.